A car-repair manual search tool on Claude Platform on AWS shows an empty document list, although uploads and downloads work. Stranger still, its role turns out to be able to delete user profiles. The IAM policy allows a single pattern, `aws-external-anthropic:*File`, on `Resource: "*"`.

The suffix wildcard explains both symptoms. It matches `CreateFile`, `GetFile`, and `DeleteFile`, but `ListFiles` ends in "files" and is left out. IAM also matches action names case-insensitively, and "Profile" ends in "file", so `CreateUserProfile`, `GetUserProfile`, `UpdateUserProfile`, and `DeleteUserProfile` are swept in.

Spelling out the Files API actions gives the intended set:

```text
aws-external-anthropic:CreateFile
aws-external-anthropic:GetFile
aws-external-anthropic:ListFiles
aws-external-anthropic:DeleteFile
```

The same explicit list is the way to deny only Files API actions.